The merchant agent in Anthropic's commerce blueprint, which supports the people running a store, does not put its own proactive suggestions into effect unreviewed. When it proactively suggests a change, a person approves it before anything goes live. Anthropic describes the result as users getting the final say while their agent watches the store.